Tomás maintains the authorization server in front of a library catalog's MCP server. His logs show authorization requests failing because the client ID is a full web address that appears nowhere in his client table.

Those clients are using OAuth Client ID Metadata Documents, added to the Model Context Protocol by SEP-991 (created 2025-07-07, Final, preserved as a historical record; the current specification governs). A URL-formatted `client_id`, such as `https://app.example.com/oauth/client-metadata.json`, is how a server recognizes one, and the URL points to JSON describing the client.

On seeing such an ID, the server SHOULD fetch the document. Two checks are mandatory. The server MUST validate that the fetched document contains a matching `client_id`, and it MUST validate that redirect URIs match those listed in the document. Since the URL comes from an unknown client, Tomás should validate it and the IPs it resolves to before fetching.